**We're on Claude's Team plan. I set a Microsoft 365 tool to Always allow, and Claude still asked me to confirm a change. Is my setting broken?**

That behavior is possible on your plan. On Team and Enterprise plans, Claude can still ask before it makes a change through the Microsoft 365 connector, even when the tool's permission is **Always allow** or the conversation's **Permission mode** is **Auto**.

On those two plans, an Owner or Primary Owner can also limit the approval choices that users have, so you may not be able to select every option. When Claude does ask, read the request and select **Allow once** to approve that change.